**Q: I'm reading our Claude Tag Slack workspaces through the Anthropic Terraform provider. How do I tell where a workspace's guest policy was set?**

Look at `sources.guest_policy` on each item returned by the `anthropic_beta_claude_tag_slack_workspaces` data source. The guest policy governs what Claude does in a channel while a Slack guest is in it, and `items.sources.guest_policy` names the settings level that value comes from. Six read-only nested attributes make up the object: `default`, `slack_channel`, `slack_default`, `slack_grid_channel`, `slack_parent_channel` and `slack_workspace`.

```hcl
data "anthropic_beta_claude_tag_slack_workspaces" "all" {
  include_inherited = true
}

output "guest_policy_source" {
  value = data.anthropic_beta_claude_tag_slack_workspaces.all.items[0].sources.guest_policy
}
```

With `include_inherited = true`, the settings take the organization's Slack defaults into account. The provider is in public beta, so breaking changes are possible.